With 50 functions exposed from a hotel's property system, a front-desk assistant on the Claude API carries every schema into every chat. The developer wrote a keyword filter that guesses which tools to send, and it misses whenever a guest phrases a request oddly.

Tool search on Claude Platform replaces the guessing. It takes two changes: each tool definition that should wait is marked with `defer_loading: true`, and a tool search tool is added to the request. The marked definitions stay outside the context window until Claude asks for them, so the 50 schemas no longer have to be loaded upfront. When a guest asks about late checkout, Claude discovers the relevant tool on demand. The cost is a little latency, one extra turn for the lookup, in exchange for a much smaller baseline of context.